**Keeping API keys on computers that follow the Enterprise Admin Console**

Some developers need `ANTHROPIC_API_KEY`, `ANTHROPIC_AUTH_TOKEN`, or `apiKeyHelper` on a computer that keeps its own managed settings beside the Enterprise Admin Console. Naming the organization in `forceLoginOrgUUID` doesn't work for them, because Claude Code then won't start any session that has one of those credentials. The managed setting for this case is `allowedAdminConsoleOrgUUIDs`, available in Claude Code 2.1.336 and later. An admin lists the organization's ID there in place of `forceLoginOrgUUID`.